An event planner switched Claude to make edits without asking, yet it stops when he has it place a venue photo from a web address onto a slide. The prompt is labeled "Security review," and he cannot find a way to silence it for good.

This is intended behavior in Claude for Google Workspace, the sidebar extension for Google Docs, Sheets, and Slides, in beta for Pro, Max, Ultra, Team, and Enterprise plans. The sidebar has two modes, "Ask before edits" and "Accept all edits," and in either one Claude stops and asks before it:

- inserts an image from a web address
- adds a link
- removes anyone's access

These prompts carry the "Security review" label and have no "always allow" option. He reviews and approves each one as it comes up.